**Where a spare Claude Code process waits**

An unclaimed spare, the Claude Code process started by the TypeScript Agent SDK's alpha `prewarm()` function (v0.3.282 or later), sits by default in a private temporary directory beneath the Claude Code config directory. The SDK creates that directory locally, which is a problem when `spawnClaudeCodeProcess` launches Claude Code inside a container or on a different machine. For such setups, name a directory that is present in the remote environment by setting `options.cwd` in the `prewarm()` call.

```typescript
import { prewarm } from "@anthropic-ai/claude-agent-sdk";

// This path must exist where Claude Code runs
const spare = await prewarm({ options: { cwd: "/path/to/project" } });
```